**What keys does the Agent SDK's example Redis session store create? I need to know before putting it on our cluster.**

The reference `RedisSessionStore` for the Claude Agent SDK for TypeScript writes four kinds of key:

```
{prefix}:{projectKey}:{sessionId}             list   main transcript entries (JSON each)
{prefix}:{projectKey}:{sessionId}:{subpath}   list   subagent transcript entries
{prefix}:{projectKey}:{sessionId}:__subkeys   set    subpaths under this session
{prefix}:{projectKey}:__sessions              zset   sessionId → mtime(ms)
```

Two lists hold the main and subagent transcripts, a set tracks the session's subpaths, and a sorted set (zset) maps each session ID to its modification time in milliseconds. On Redis Cluster, keys sharing the `{projectKey}:{sessionId}` prefix should hash to the same slot, so wrap them in `{...}` hash tags. The lists are unbounded; add a TTL with `EXPIRE` in a subclass if you need one. This is reference code, not maintained for production.